Dana, an engineering manager, has a backlog of hard problems that each take one of her developers about a day. Her company builds on Azure, and she wants to know whether an AI model available there is claimed to handle work of that size or only small snippets.

Anthropic's Claude in Microsoft Foundry page addresses this under its coding use case. Anthropic says there that its models are "at the forefront of coding, math, and reasoning skills." It also says that Claude can complete complex engineering tasks to solve problems that would typically take a full day of engineering work. These are Anthropic's own claims about Claude, and they match the scale Dana is asking about. Claude is generally available in Microsoft Foundry, so her team can deploy it through the Azure tools and workflows it already uses.